A records clerk's software vendor is adding an MCP tool that finds archived building plans. The developer wants the tool to say where a plan lives without sending the whole file along with the answer.

For this, the tool-design reference of the `build-mcp-server` skill (in the `mcp-server-dev` plugin, repository anthropics/claude-plugins-official) lists the `resource_link` content type. It is a pointer: the tool returns an address, and the client fetches the content later. Its shape is:

```
{ type: "resource_link", uri, name?, description? }
```

The `uri` field identifies the resource. The question marks mean that `name` and `description` are optional, so the developer can add a label and a short explanation for each plan or leave them off. The reference recommends this type for large payloads, or when the client might not need the content, so that the client decides whether to fetch it.